**Q: How does the automated PR reviewer in the Claude Cookbooks repo decide whether to approve something or block it?**

The `review-pr-ci` command in anthropics/claude-cookbooks defines three possible outcomes and tells Claude to pick one based on the code review findings. APPROVE, posted with `--approve`, applies when the code looks good and no significant issues were found. REQUEST_CHANGES, posted with `--request-changes`, is for critical issues that must be fixed before merging. COMMENT, posted with `--comment`, covers suggestions or minor issues that don't block merging. A pull request with only small suggestions would therefore get COMMENT, while one with a critical problem would get REQUEST_CHANGES. Each flag is passed to `gh pr review` when the review is posted to GitHub.